**Q: Showing async tools in Claude Managed Agents at a team meeting tomorrow, and I want the release note on screen while the deploy is still going. What do I tweak?**

Slow down the pretend deploy. In the Python tutorial program, `run_deploy` stands in for your deployment code and sleeps for 2 seconds, so it can finish ahead of the draft. Make it sleep for 60:

```python
def run_deploy(tool_input: dict[str, object]) -> str:
    time.sleep(60)
    if "branch" not in tool_input:
        raise ValueError("branch is required")
    return "Deployed to staging."
```

Then run the program again with a new session: create one with async tools turned on and put its `sesn_` ID in `session_id`. The longer sleep gives the `claude-opus-5-6` agent time to deliver the draft while the tool runs in the background. Message wording still varies by run. The feature is in beta (`managed-agents-2026-04-01`).